An equity research associate has a logo file 200 pixels wide and a style sheet asking for a 2-point border. She is adjusting an existing slide in its raw markup and needs both measurements in the numbers that PowerPoint stores.

PowerPoint OOXML expresses such sizes in EMUs. According to the unit conversion table in the pitch-deck skill's PowerPoint XML reference (Pitch Agent plugin, anthropics/financial-services repository), 1 point equals 12700 EMUs, and 1 pixel at 96 DPI equals 9525 EMUs.

Her 2-point border is therefore 2 × 12700, or 25400 EMUs, written on the outline element as `<a:ln w="25400">`. The logo's 200 pixels, counted at 96 DPI, come to 200 × 9525, or 1905000 EMUs, which is the value for the width attribute `cx` in `<a:ext>`. The figure of 9525 is stated for 96 DPI, so that condition goes with it.